**`metadata.pluginRoot` in Claude Desktop on 3P**

`metadata.pluginRoot` is a setting that a plugin marketplace's `marketplace.json` can contain, but Claude Desktop on 3P doesn't add `pluginRoot` to a plugin's path. Plugins whose `source` depends on it go missing from the **Plugins** page. Write each `source` as `./` followed by the full path from the repository's root, using forward slashes:

```json
{
  "name": "expense-policy",
  "source": "./plugins/expense-policy",
  "description": "Answers questions about Acme travel and expense policy"
}
```